A security reviewer asks what happens if text inside a clinical note tries to steer the model reading it toward writing files or reaching the network. In clinical-note-extract, a skill in Anthropic's experimental Claude for Healthcare plugin, the answer is structural. Extraction is done by workers running as the `note-extract-worker` subagent, defined in `agents/note-extract-worker.md` with an empty tool list:

```
tools: []
```

With no tools available, untrusted note text cannot reach write or network tools. The workers follow the 7 hard rules in `references/rules.md`. Each one also sees exactly one note in a clean context. According to the skill's README, that design means no in-context batching, where several notes share a context, and no recall collapse.